**Grouping models without parsing their names**

Dmitri groups Claude models into families in a cost-planning tool. His code searches each identifier for words like "opus" or "haiku", and every unfamiliar name means another special case.

The Claude Models API (`GET /v1/models`) supplies the grouping in each model's `line` field, and a line should not be inferred from the `id`. Values are `haiku`, `sonnet`, `opus`, `fable` and `mythos`; for example, `opus` covers both Claude Opus 4.5 and Claude Opus 4.6. Two cases need handling: `line` is `null` when a model belongs to no line, and more lines may be added.

```bash
curl -s https://api.anthropic.com/v1/models \
    -H 'anthropic-version: 2026-10-21' \
    -H "Authorization: Bearer $ANTHROPIC_API_KEY" \
  | jq '.data[] | {id, line}'
```

Dmitri removes the string matching, files null values under "Other", and lets an unrecognized line create its own group instead of raising an error.